**`--drain-grace-sec`**

`--drain-grace-sec` decides what a Claude Code self-hosted runner does after its active sessions finish. At the default of `0`, it exits immediately without polling for more, so an orchestrator such as Kubernetes can restart it with a fresh disk, ready for any owner (a user account or Claude Tag agent). A positive value makes it poll the locked owner's queue for that many seconds before exiting. The lifecycle isolates each owner's checked-out code, and the runner doesn't have to delete disk state between owners. Self-hosted environments are in public beta on Team and Enterprise plans.